# Typing the content blocks: Python definitions for Inference hooks

Static types make it visible which fields an Inference hooks AI security server (a Claude Enterprise feature) may trust to be non-null. These Python definitions encode the rules:

```python
from typing import Any, NotRequired, TypedDict

class TextBlock(TypedDict):
    type: str
    text: str

class ToolUseBlock(TypedDict):
    type: str
    id: str | None
    tool_name: str | None
    input: Any
    tool_info: NotRequired[dict]

class ToolResultBlock(TypedDict):
    type: str
    content: str
    is_error: bool
    tool_name: str | None
    tool_use_id: str | None

class AttachmentBlock(TypedDict):
    type: str
    file_name: str | None
    media_type: str | None
    size_bytes: int | None
    text: str | None
```

Only four things are never `null`: `type`, a text block's `text`, and a tool result's `content` and `is_error`. Every other field shown can be `null` when its value is unknown, except `tool_info`, which is optional instead. It describes who runs or provides the tool, is present only on a tool call frame, and is left out elsewhere.

`content` is a plain string because the tool's output arrives as text, parts joined by newlines, with placeholder markers in place of binary parts such as images. `is_error` reports whether the call failed. `tool_name` is repeated on the result so a policy needn't look back at the call.

An attachment has no bytes field. Its `text` holds extracted document text, an audio transcript or link metadata when available; an image has `file_name` and `text` as `null`.

Keep the union open. A block with an unfamiliar `type` guarantees only `type`; you may inspect its other fields but must not reject the request over it.